**Front-end dev here. How should I lay out an answer that Claude produced with its web search tool? Right now I just dump the text.**

The response from Claude's built-in web search tool is structured for rich UI rendering, so you can do more than print text. The Claude Academy course "Claude with Google Cloud's Vertex AI" describes the typical layout in four parts:

- Text blocks are displayed as regular content.
- Web search results are shown as a reference list at the top.
- Citations are rendered inline, with links back to the cited material.
- Cited text is highlighted to show how Claude supports its statements.

Each individual result, a `WebSearchResultBlock`, carries a title and URL that suit the reference list.